**transcript_path and Claude Code transcripts**

`transcript_path` is a field that every Claude Code hook receives. It points to a JSONL file containing the full session history. Claude Code logs everything to such transcript files, which gives visibility into tool calls and responses without any setup. A SessionStart hook, which fires when a session begins or resumes, can log where each transcript lives:

```json
{
  "hooks": {
    "SessionStart": [
      {
        "hooks": [
          {
            "type": "command",
            "command": "jq -r '\"Session: \" + .transcript_path' >> ~/.claude/sessions.log"
          }
        ]
      }
    ]
  }
}
```